A Claude for Work customer, as the data Controller of its Team or Enterprise plan account, may access the data submitted by its Users and may export it. Conversation history is one example of such data. The Controller role comes from Anthropic's Commercial Terms of Service and belongs to the customer organization that created the account. Anthropic acts as the Processor, handling the same data on the customer's behalf to provide the Claude service.